**Is it always right to append the assistant response to history?**

*I've assumed every Claude Messages API response goes into `messages`, whatever happens. Does that hold when async tools and server tools are mixed?*

There's an exception. Suppose a response has a `server_tool_use` or `mcp_tool_use` block that no later block answers, so the server tool or MCP connector call is unfinished. In an async tools conversation, you keep that response only for two stop reasons: `pause_turn`, where you send it back with no `user` message after it, and `tool_use`, where you answer its `tool_use` blocks. For any other `stop_reason`, `max_tokens` for example, leave the response out of `messages`.

One side effect concerns prompt caching: after a response that you leave out, a late async result can invalidate the cache from the previous result on.